**How can I tell which parameters an MCP tool accepts and which ones are mandatory?**

Every MCP (Model Context Protocol) tool has a schema defining its parameters, and `/mcp` in Claude Code displays it. The plugin-dev toolkit's tool-usage reference gives this JSON example:

```json
{
  "name": "asana_create_task",
  "description": "Create a new Asana task",
  "inputSchema": {
    "type": "object",
    "properties": {
      "name": {
        "type": "string",
        "description": "Task title"
      },
      "notes": {
        "type": "string",
        "description": "Task description"
      },
      "workspace": {
        "type": "string",
        "description": "Workspace GID"
      }
    },
    "required": ["name", "workspace"]
  }
}
```

Beside the tool's `name` and `description` sits `inputSchema`. Its `properties` list each parameter with a `type` and `description`, and its `required` array names the mandatory ones, here `name` and `workspace`.